The pretrained model underlying Claude is not inherently good at answering questions or following instructions. The final version of Claude, the one available through the API, went through fine-tuning and RLHF (reinforcement learning from human feedback) to become more helpful and capable. This distinction comes from the evaluation set of the Claude Cookbook guide on retrieval augmented generation, published July 2, 2024.